`format=full` is the metadata server query parameter that makes a Google identity token carry the `email` claim, the service account's readable address. In Workload Identity Federation (WIF) to the Claude API, the Anthropic federation rule matches on that claim, so the parameter belongs in the request: `audience=https://api.anthropic.com&format=full`. The gcloud CLI offers another way to get such a token:

```bash
gcloud auth print-identity-token \
  --audiences="https://api.anthropic.com" \
  --include-email
```